The resilient bot checklist for Meeting SDK Linux, in the partner-built Zoom plugin of anthropics/knowledge-work-plugins, includes four practices for working with the SDK itself. Always check capabilities before calling methods. Use heap memory mode for raw data. Detect the SDK version at compile time or runtime. Test with the actual SDK headers rather than documentation examples. The same guide's initialization code shows the heap setting for raw audio:

```cpp
init_params.rawdataOpts.audioRawDataMemoryMode = ZoomSDKRawDataMemoryModeHeap;
```